Before launch, the developer of a grant-writing assistant is listing the DNS work ahead. The homepage is `https://www.example.com`, one redirect URI is on `login.example.com`, and she has budgeted a separate ownership check for each hostname, repeated with every release.

Her product is a Linked billing app, the beta Claude Platform OAuth feature that bills Claude API requests to a customer's linked organization. For these apps, a domain is a hostname with any leading `www.` dropped, and the app's domain is whatever domain its homepage has. Hers is therefore `example.com`.

Proving that domain, by adding the DNS TXT record that the Claude Console supplies, covers `example.com` and its subdomains, including `login.example.com`. Once proven, a domain stays proven, so one check replaces her whole list. An organization with invoiced billing, where Anthropic invoices API usage in place of prepaid credits, proves no domain at all.